**What wording goes on the browser actions I skip once something earlier in the batch breaks? And is one combined result enough?**

One combined result isn't enough. With the browser use tool (`browser_toolset_20260801` on the Claude API), a batch is several member calls in a single turn. Suppose a `left_click` fails on a stale element reference and `type` and `key` calls follow it. The click gets its own error describing the stale reference, and each later call gets a separate result under its own `tool_use_id`, with `is_error: true`, `"toolset_name": "browser"` and this text:

```json
{
  "type": "tool_result",
  "tool_use_id": "toolu_01FkP8rTz6uYh2mNq4LsXw7v",
  "toolset_name": "browser",
  "is_error": true,
  "content": "Not executed: an earlier action in this turn failed."
}
```

In that example you send this result twice, once for `type` and once for `key`.